MeetGeek has an entry among the plugins in the Claude marketplace, where it is described as an "MCP server for MeetGeek API integration." The server connects to the API of MeetGeek.ai, an AI-powered meeting assistant, and supplies tools for managing four kinds of material: meetings, transcripts, highlights and insights. Its marketplace page includes an "Add to Claude" link.